Rendering a product video takes minutes, and Sofia's tool for it produces progress along the way. She wants to give Claude an interim update now and the finished link afterwards, both tied to the same call.

In the Claude Messages API, setting `status` to `"running"` on a `tool_result` block keeps the tool call open, so that later `user` messages can send more results for it. Three conditions apply. The call must be to a custom tool that the request defines. The model must have made the call directly, not from code execution. The request must also declare the `wait_20261101` tool.

```json
{
  "type": "tool_result",
  "tool_use_id": "TOOL_USE_ID",
  "status": "running",
  "content": "Render queued, 10% done."
}
```

When the video is ready, Sofia sends a later `user` message with a result for the same `tool_use_id` and `status: "completed"`, which ends the call.